**Does Cyera consider Claude Cowork enough for team-level work as well as individual use?**

Cyera's two AI leaders drew a distinction. Steve Klementowski, VP of AI, said, "Claude Cowork is great for being a personal agent." Joe Tustin, Principal Technologist for Applied AI, said that different functionality is required for some more teamwork, and he gave a team agent as the example. Tustin illustrated the gap with something he sees often at Cyera: the agents belonging to people who support executives produce a lot of work. That led him to ask what happens when such a person goes on vacation and their laptop isn't open any longer.